**Decision guide: which Claude Code login setting do you need?**

Claude Code has several keys that shape how people sign in. Pick by goal, then check the scope. "Managed" means the settings your organization deploys. "User" means `~/.claude/settings.json`. "Any file" covers those two plus the project file `.claude/settings.json` and the local file `.claude/settings.local.json`.

**You want to restrict the way people log in.** Choose `forceLoginMethod`, which limits login to claude.ai, Claude Console or a cloud gateway. Any file can hold it.

**You want the login screen to connect to a specific gateway.** Choose `forceLoginGatewayUrl`, which sets that gateway URL. It is limited to user or managed settings, so unlike `forceLoginMethod` it cannot be placed in a project or local file.

**You want claude.ai logins tied to your organization.** Choose `forceLoginOrgUUID`. Any file accepts the key, but enforcement comes only from managed settings. Putting it in a repository's project file does not enforce the pin.

**You want to require an Anthropic sign-in.** Choose `enforceAnthropicSignIn`. It requires either a claude.ai login on Anthropic's API or an Enterprise Admin Console sign-in, and it is a managed-only key.

**Your cloud gateway sits on public IPv4 space that your organization uses internally.** Choose `gatewayInternalNetworks`, which lets `/login` reach a gateway on such addresses. This key is managed-only as well.

Without an administrator, a developer can set `forceLoginMethod` and, in user settings, `forceLoginGatewayUrl`. Enforcing `forceLoginOrgUUID`, or using `enforceAnthropicSignIn` or `gatewayInternalNetworks`, takes a managed deployment.